Claude Managed Agents session messages get a special kind of Transcript, the readable JSON message copy that accompanies a Safety Case in Enterprise Frontier Safeguards (beta). Three values differ from an ordinary message. `request.metadata.user_id` holds the session's ID, in the form `sesn_...`, instead of your own user ID. `request.model` reads `claude-managed-agents`. `response` is `null`. The `request.messages` field holds placeholder text, and its wording can change, so do not parse it.